**Q: What does the financial-statements skill in Anthropic's finance plugin actually produce, and can I put its output straight into a filing?**

The financial-statements skill, part of the finance plugin in Anthropic's knowledge-work-plugins GitHub repository, generates financial statements: the income statement, the balance sheet and the cash flow statement. It adds period-over-period comparison and variance analysis to them.

Its output should not go directly into a filing. The skill carries an explicit notice that it "assists with financial statement workflows but does not provide financial advice," and that all statements should be reviewed by qualified financial professionals before use in reporting or filings. Treat what it generates as material for a qualified professional to review first.